A protocol writer describing trial monitoring has several questions to answer at a general level. Who does the monitoring? What type is it, how often does it happen, and how far does it extend? Who receives the reports, and will the monitoring be independently audited? Pointing to a separate detailed clinical monitoring plan is permitted. These instructions come from Section 10.1.7 (Clinical Monitoring) of the NIH/FDA clinical trial protocol template included with the clinical-trial-protocol skill in the anthropics/healthcare GitHub repository.